A team lead likes to read about a tool before asking colleagues to install it. Her team is about to add C# support to Claude Code, and she wants to find the project behind the language server that the setup instructions name.

The README of the csharp-lsp plugin, which sits in Anthropic's claude-plugins-official repository, gives the pointer under "More Information". Its link labeled "csharp-ls GitHub" leads to the GitHub repository razzmatazz/csharp-language-server, at https://github.com/razzmatazz/csharp-language-server. Three similar names are involved. The Claude Code plugin is csharp-lsp, the language server that gets installed is csharp-ls, and the repository that is home to that server is named csharp-language-server, under the razzmatazz account.